Progress updates are the reason `thinking` blocks keep arriving from Claude Sonnet 5.5 when a Claude API request sets `"thinking": {"type": "between_tools"}`. These updates are the notes Claude writes between tool calls, and they are delivered as `thinking` blocks containing summary text. Their presence is expected with this type. Return them exactly as received, together with the rest of the turn.